A wedding-planning startup prototyped its Claude assistant in Go and is now rewriting it in C# to match the rest of the stack. The engineer translates line by line, puts the list of tools at the front of the call as before, and finds it doesn't match the C# method.

Both SDKs include the tool runner, a beta helper that runs tools when Claude calls them, but the arguments are ordered differently. Go's `client.Beta.Messages.NewToolRunner(tools, params)` wants the tools first and the request parameters second. C# reverses this, so `client.Beta.Messages.ToolRunner` takes a `MessageCreateParams` first and the tools second:

```csharp
var runner = client.Beta.Messages.ToolRunner(
    new MessageCreateParams
    {
        Model = Model.ClaudeOpus5_6,
        MaxTokens = 1024,
        Messages = [new BetaUserMessageParam { Content = "What's the weather like in Paris?" }],
    },
    [getWeatherTool, calculateSumTool]
);
```

The method name changes as well: the C# version has no `New` prefix.